**Checking which add-ons earn their keep**

After a year of rolling out integrations and custom extensions, an IT lead named Hassan wants evidence of which ones people touch before he decides what his small team keeps maintaining.

Four organization analytics methods in the Anthropic TypeScript SDK cover this, one per kind of item:

- `client.organization.analytics.connectors.list` calls GET /v1/organizations/analytics/connectors and returns `AnalyticsConnectorActivitiesPageCursor`.
- `client.organization.analytics.plugins.list` calls GET /v1/organizations/analytics/plugins and returns `AnalyticsPluginActivitiesPageCursor`.
- `client.organization.analytics.skills.list` calls GET /v1/organizations/analytics/skills and returns `AnalyticsSkillActivitiesPageCursor`.
- `client.organization.analytics.artifacts.list` calls GET /v1/organizations/analytics/artifacts and returns `AnalyticsArtifactActivitiesPageCursor`.

Each takes a params object and gives back a page of activity records, so Hassan makes one call for every category he reviews.

```ts
// client is the Anthropic SDK client
const connectors = await client.organization.analytics.connectors.list({ ...connectorParams });
const plugins = await client.organization.analytics.plugins.list({ ...pluginParams });
```